No tier parameter exists on the Admin API's `POST /v1/organizations/invites`. On Claude Enterprise plans whose members come out of a finite seat pool, the endpoint chooses for you and takes a seat from the lowest tier that still has one available. It never buys a seat. With the pool fully used, the request fails with a 400 error. The fix is to add seats in the organization's plan management and then send the request again.